**`claude remote-control` and background MCP tasks**

`claude remote-control` sessions gained background MCP tasks in Claude Code 2.1.361, dated January 6, 2027. MCP is the open standard used by MCP servers, and with this addition Claude is told when an MCP server's task finishes during such a session.

```
claude remote-control
```